Kofi, a warehouse systems analyst, holds the API key for the shipping system. He submitted it through a setup link, yet Claude still reports in the team's channel that it can't use the credential. He asks the admin, Ingrid, whether he should submit it again.

The credential may be waiting for approval. In Claude Tag, a credential that a teammate submitted through a setup link waits as **Approval needed** until an admin approves it.

Ingrid opens admin settings, goes to **Notifications** or **Home**, and selects the **Requests** tab. She finds Kofi's submission marked **Approval needed**, clicks **Review**, and then clicks **Approve**.

To confirm the result, she starts a new thread in a channel where the connector applies and asks Claude to make a small read against the shipping API.